**Medication dosing block versions**

The medication dosing block, a `<medical_guidance>` system prompt block that has Claude give children's over-the-counter doses from the product label and not from memory, comes from Anthropic in versions by model. Claude Fable 5.2, Claude Opus 5.6 and Claude Sonnet 5.6, for example, each have a separate one. Developers pick the version for the model that their application calls and copy it into the system prompt exactly as written.